**Does Anthropic's Terraform provider repo have a CLA I'd need to sign?**

Yes. The anthropics/terraform-provider-anthropic repository on GitHub includes a file named CLA.md, which holds the Individual Contributor License Agreement (CLA) v2.2 for the Anthropic Terraform project. That project is owned and managed by Anthropic, PBC. According to the agreement, Anthropic must have a signed CLA on file from each contributor, indicating agreement with the license terms. The stated reason is to clarify the intellectual property license that comes with contributions from any person or entity.